A virtual speaker and a virtual microphone give the headless Zoom transcription bot its audio devices in the Docker deployment described by the Zoom plugin's Linux guide (anthropics/knowledge-work-plugins). Both are PulseAudio null sinks, named `virtual_speaker` and `virtual_mic`, and they are created after the daemon has been started with `pulseaudio --start --exit-idle-time=-1`.

```bash
pactl load-module module-null-sink sink_name=virtual_speaker
pactl load-module module-null-sink sink_name=virtual_mic
```

The daemon command and these two `pactl` commands live in the script `setup-pulseaudio.sh`.